**Our service only calls older Claude models. Do we need to plan work for these thinking-block prefix checks?**

That depends on whether any of them is a model with preserved thinking. The prefix check, which tests whether the content before a thinking block has changed, runs on each request that sends thinking blocks back to such a model. If your application calls none of them, you have nothing to change.

The models with preserved thinking are Claude Fable 5.2 and 5.1, Claude Mythos 5.2 and 5.1, Claude Opus 5.6 and 5.5, Claude Sonnet 5.6 and 5.5, and Claude Haiku 5.5. Once you move to one of these, every request that returns thinking blocks to it gets checked.